A tool call in Claude for Excel, PowerPoint, Word or Outlook that had to wait for the user's approval before running is tagged `manual` in `tool.accept_decision`. A refusal, or a press of Stop before any answer, shows on the same `agent.tool_execution` span as `tool.error_type` `user_rejected` together with `tool.success` `false`. Calls that began with no approval needed include most read-only tools, tools of a connector the user always allows, and most built-in edit tools under "Skip all permissions" or "Accept all edits"; their tag is `auto_accept`. Claude Enterprise and direct-provider deployments receive these values on their own OpenTelemetry collector.